**What to read before enabling a custom connector**

Security risk is the reason to pause before turning on a custom connector for Claude in Excel, PowerPoint, Word, or Outlook. Claude for M365 supports these custom links to external tools, but the review should come first and the enabling second. Guidance on what to weigh is in a Claude support article titled "Get started with custom connectors using remote MCP", found at https://support.claude.com/en/articles/11175166-get-started-with-custom-connectors-using-remote-mcp.